An auditor reading telemetry from Claude for Excel, PowerPoint, Word, or Outlook may find users' prompts but not what Claude wrote back in chat. That gap is expected. Chat reply text reaches a custom OpenTelemetry collector for Claude for M365 only when an administrator-managed settings document selects it; without that selection, it is not part of the export.